A chart in an equity research initiation report should never sit on a standalone page; it is embedded in the text instead. It should also use its space efficiently for high information density and carry annotations that point out key insights. Across the report, a variety of chart types adds visual interest, and tables can include sparklines, tiny trend lines inside cells, where that is appropriate. This guidance is part of the chart style rules in `report-template.md`, which belongs to the initiating-coverage skill in Anthropic's anthropics/financial-services repository.